The administrator of a dental supply company wants to give the sales director more capacity in Claude. She opens the member list on the Claude Team plan and clicks the menu beside his name, but the higher option isn't there.

Nothing is broken. The Tier dropdown in Organization settings > Members shows only the seat types that the plan already owns. This company has zero Premium seats, so "Premium" doesn't appear yet.

The fix is to purchase at least one Premium seat first. An Owner or Primary Owner goes to Organization settings > Organization and access, clicks "Manage" under "Total seats," then "Add or change seats," clicks "+" next to Premium, and finishes with "Next," the confirmation box and "Confirm & purchase." Once the plan includes a Premium seat, "Premium" can be selected in the sales director's Tier dropdown.